**Claude Models on Google Cloud (Anthropic managed): usage and cost endpoints**

Claude Models on Google Cloud (Anthropic managed) supports both endpoints of the beta Usage and Cost Analytics API. Calls go through the organization-level base URL and authenticate with Google Cloud credentials, which take the place of an Admin API key. Each endpoint has its own IAM permission. The `/usage` endpoint, which reports token and request counts, requires `usageAnalytics.list`. The `/cost` endpoint, which reports cost in USD, requires `costAnalytics.list`.